Amara is partway through analyzing her team's message broker. She has mapped what runs before login and next wants to study how unusual option combinations interact, without losing what she has learned.

The early reachability audit, stage 2 of the attack-surface-analysis skill in the Claude Security plugin for Claude Code, writes `handoff.md` for stage 3, which covers non-default configuration combinations. Following the specification in SKILL.md, the file contains:

- the pin, which every reachability claim is relative to
- the entry points
- the authentication boundary locations, one per mechanism, with file:line
- a summary of the implemented state machine (state variables and dispatch structure)
- the security enforcement points recorded along the way
- counts of intended-early and unintended-early items
- summary numbers
- open items

The authentication boundary and state guards recorded in stage 2 serve as enforcement points for stage 3.